`openssl verify` is the check that gates serving the new certificate after setup has been rerun to replace a setup-created certificate authority (CA) on a Claude Enterprise MCP tunnel. It tests whether the stored CA signed the stored server certificate. On Docker Compose, run it in the deployment directory:

```bash
sudo openssl verify -no-CApath -no-CAstore -CAfile data/ca.crt data/tls.crt
```

Proceed only when it prints `OK`. With any other result, revoke nothing.